Mei administers Slack for a design agency. She allowed `*.example.com` so that Claude could call a client's site, yet a request to `example.com` is reported as blocked. After she adjusts things, a different hostname is blocked.

Both symptoms come from how Claude Tag (Claude in Slack) matches domain entries, the hostnames an admin allowlists in a bundle. An entry must match the exact host. The wildcard `*.example.com` covers subdomains but not `example.com` itself, and `www.example.com` and `example.com` count as different hosts, so Mei needs an entry for the bare domain as well.

The second block usually means the request moved. If a page redirects, or loads from a CDN or a sign-in host, that other host has to be allowed too. Mei doesn't have to trace it by hand, because Claude names the host it was blocked on.